**Code review checklist: PKCE in a Zoom OAuth integration**

PKCE (Proof Key for Code Exchange) protects an OAuth authorization code by pairing a secret `code_verifier` with its hash, the `code_challenge`. The PKCE guide in the Zoom plugin of Anthropic's knowledge-work-plugins repository names three common mistakes: not storing the verifier, using the less secure `plain` method instead of `S256`, and exposing the verifier. The first three checks below match those mistakes, and the fourth covers how the guide's callback example ends.

**Check 1: does the callback reuse the original verifier?** Calling the helper `generatePKCE()` a second time produces a new verifier, and it will not match the challenge sent at authorization. The callback has to read the stored value.

```javascript
// ❌ WRONG: Generating new verifier on callback
const { code_challenge } = generatePKCE(); // New verifier!

// ✅ CORRECT: Retrieve stored verifier
const code_verifier = req.session.pkce_verifier; // Original verifier
```

**Check 2: is the method `S256`?** Any `code_challenge_method: 'plain'` should become `code_challenge_method: 'S256'`, which uses SHA256 hashing.

**Check 3: is the verifier kept out of the authorization URL?** Of the PKCE values, that URL carries only the challenge and its method. The verifier is sent later, in the token exchange.

```javascript
// ❌ WRONG: Including verifier in URL
authURL.searchParams.set('code_verifier', verifier);

// ✅ CORRECT: Only send code_challenge
authURL.searchParams.set('code_challenge', challenge);
authURL.searchParams.set('code_challenge_method', 'S256');
```

**Check 4: are both outcomes of the exchange handled?** In the guide's example, a successful call saves the two tokens and then removes the verifier from the session, while a failed call returns HTTP 500.

```javascript
const { access_token, refresh_token } = response.data;
await saveTokens({ access_token, refresh_token });
delete req.session.pkce_verifier;

// in the catch block
res.status(500).send('Token exchange failed');
```